**The second request cannot find `/tmp/number.txt`**

A Python application has Claude write `/tmp/number.txt` with the code execution tool, then asks about the file in another Messages API call, and it is gone. That call named no container, so it ran in a new one. Reusing the first sandbox, which is possible until it expires 30 days after creation, takes the tool definition again plus the earlier response's ID in the `container` argument. Here `response1` is the first call's response:

```python
response2 = client.messages.create(
    container=response1.container.id,
    model="claude-opus-5-6",
    max_tokens=4096,
    messages=[{"role": "user", "content": "Read '/tmp/number.txt' and square the number"}],
    tools=[{"type": "code_execution_20250825", "name": "code_execution"}],
)
```